**Once I add a block entry in Claude Tag, that host is completely unreachable for Claude, correct? And could I narrow it to just one path?**

The first assumption is wrong. A block entry, a domain entry on a Claude Tag Bundle that refuses requests to named hosts, leaves some ways of reaching the host open. Opening a page with Claude's fetch tool is one example. Review which requests domain entries don't cover before you depend on a block.

As for narrowing it: by default the entry matches every port, method, and path. Blocking just part of a host is less dependable, and it can break some tools. These entries are managed with the Claude Tag API, in beta for Claude Enterprise organizations only.